Connecting the bootstrap sign-in of Claude Desktop on 3P to an identity provider starts with a desktop app registration there, as a public client with PKCE. Its OAuth client ID goes into the required `clientId`. If no HTTPS `issuer` with OIDC discovery is set, two HTTPS endpoints stand in for it: `authorizationUrl` and `tokenUrl`, used together. Scopes are separated by spaces in `scopes`, and the audience of the token has to be the one the bootstrap server validates. All of these are attributes of `bootstrapOidc`, shown here with placeholders:

```json
{
  "clientId": "desktop-app-id",
  "authorizationUrl": "https://login.example.com/authorize",
  "tokenUrl": "https://login.example.com/token"
}
```